Claude Opus 5.5 at `medium`, its default effort, was the cheaper model in a same-level comparison with Claude Fable 5.2 on Anthropic's internal agentic-coding benchmark. Its cost per attempt was under two thirds of what Claude Fable 5.2 cost at `medium`. The Claude Fable 5.2 figure rests on a single run, with one attempt per task.